Imagine a file-processing subagent that asked for approval of a tool call which the client no longer intends to answer. In a Claude Managed Agents (beta) multiagent session, its thread can go straight to the archive. An interrupt is required only for threads that are running, and this one is blocked in `requires_action`, a state that the archive rule counts as idle. Check one thing first: if the thread is part of a dynamic workflow run that is still open, archiving it is not possible.